**The `path` of a `memory_prefix` item**

The `path` field of a `memory_prefix` item, the directory marker from the beta Claude API endpoint List Memories, holds the rolled-up path prefix with its trailing `/`, such as `/projects/foo/`. Passing that value as the `path_prefix` query parameter on a subsequent list call drills into the directory. Note that `path_prefix` appears in request URLs and must not include secrets or personally identifiable information.

```
GET /v1/memory_stores/{memory_store_id}/memories?path_prefix=/projects/foo/
```